Claude Docs, the feature on paid Claude plans for rich-text documents written together with Claude, can pull data from a user's connected tools into charts and diagrams right in the page. Each chart or diagram is a snapshot, not a live feed, so it doesn't update on its own when the underlying numbers change. To see the latest figures, the user asks Claude to refresh it, and Claude pulls fresh data from the connected tools and updates the chart.